A developer looking for the official way to handle agent skills (structured instructions for agent workflows) over the Model Context Protocol should start at the GitHub repository modelcontextprotocol/ext-skills. The Skills Over MCP Working Group maintains the official MCP Skills extension there. When the extension has to be named exactly, its identifier is `io.modelcontextprotocol/skills`.